**Response shape of `GET /v1/organizations/tunnels`**

`GET /v1/organizations/tunnels`, the beta List Tunnels endpoint of the Anthropic Admin API, responds with an object that has two fields. `data` is an array of `BetaOrganizationTunnel` objects, which represent the organization's MCP tunnels. `next_page` is either a string, the opaque cursor for the next page, or `null` if there are no more results. The endpoint is deprecated and will be removed after a migration window, with `/v1/tunnels` on the Claude API superseding it.